`session.agent.model` is the model recorded in a Claude Managed Agents session's resolved `agent` snapshot. The road trip planner quickstart in anthropics/claude-quickstarts reads it to fill the model shown in the app's header. As a result, the header displays what the API resolved rather than what the client asked for when it sent a per-session `model` override. Since an override never changes the stored agent, clicking "New trip" returns to the model that the agent is configured with.